The `environment:` list of the `cma-server` service in `docker-compose.yml` decides which variables reach the server container in the self-hosted Claude Managed Agents Compose stack. Nothing outside that list is passed in. To supply another variable, such as a credential, put its name in the list and its value in `.env`, then run:

```bash
docker compose up -d
```

A restart won't do the job, because restarting doesn't read `.env` again.